**How to request fast mode on Claude Opus 4.7**

Fast mode is an Anthropic research preview in which output is generated much faster, at premium pricing. These steps follow Anthropic's May 12, 2026 instructions for using it with Claude Opus 4.7 through the API.

1. **Confirm access.** When Claude Opus 4.7 was added to fast mode on May 12, 2026, access was by waitlist, as it was for fast mode on Claude Opus 4.6.

2. **Accept the cost.** The faster output comes at a premium price. Anthropic said that the pricing and the rate limits on Opus 4.7 were the same as those for fast mode on Opus 4.6, so a developer who had used the preview on the earlier model already knew both.

3. **Name the model and set the speed.** The request pairs two settings, one that selects Claude Opus 4.7 and one that asks for fast mode:

```
model: "claude-opus-4-7"
speed: "fast"
```

4. **Send the header.** The same request also carries the fast mode header:

```
fast-mode-2026-02-01
```

A fast mode request for Claude Opus 4.7 therefore has three parts: the model identifier `claude-opus-4-7`, the `speed` setting with the value `"fast"`, and the `fast-mode-2026-02-01` header. Anthropic's instructions list all three together.